The low-code automation tool used by a catering company can attach files to an outgoing request, but it labels each one with its bare name and drops the folders. A developer there wants to use it to publish a new event-quote add-on for Claude.

In the Plugins API for Claude Enterprise organizations, `POST /v1/organizations/plugins` takes a `multipart/form-data` body whose `files[]` field works in two ways. It accepts one `.zip` or `.plugin` archive, or it accepts a separate part per file. With separate parts, each part's file name is that file's path inside the plugin, for example `.claude-plugin/plugin.json` for the manifest, the file in which a plugin declares its name and version.

A manifest that arrives as plain `plugin.json` is not found. Because this tool cannot set paths, the developer should pack the plugin into a single archive and send that. The call needs the `write:plugins` scope.